Priya, a data engineer at a logistics company, has a Google Cloud project that her admin prepared for Claude. She wants a Python script to reach Claude with her Google credentials, and she isn't sure which package to install.

Her project uses Claude Models on Google Cloud (Anthropic managed), the service where Anthropic operates the Claude API and Google Cloud handles access. To call it from Python, she installs the Anthropic SDK together with its Google Cloud extra:

```bash
pip install -U "anthropic[google_cloud]"
```

The name in square brackets, `google_cloud`, is the extra. She needs Python 3.10 or later for this. With the package installed, her code can import `AnthropicGoogleCloud`, the Python client for this service, and she needs no Anthropic API key because the service doesn't use them.